What Claude sees must not shift when a turn is resumed from a server timeout or `max_tokens` stop. A resuming request whose field changes alter those blocks gets `resumption_request_changed` back. One permitted field that can have this effect is `thinking.block_binding`: the Resumable Messages beta on the Claude API lists it as changeable, yet a new value fails when it modifies the blocks Claude sees and the token is from one of those two stops.